Bucket, encryption key, and access roles are all in place for a wedding-planning assistant's Amazon S3 storage. The developer now considers uploading a dummy file by hand to see whether Anthropic can reach the bucket.

A check is already built into the Claude Console. For customer-owned storage, the Enterprise Frontier Safeguards (beta) feature that keeps a workspace's Sealed Safety Data in your own cloud account, the final setup step is to connect the bucket and test it. Both happen through the **Connect storage** dialog, which hands out the setup file and tests the setup. An Organization Admin is the person who does this.

A passing test means the bucket can be used in a workspace. That first use, selecting it for a workspace and saving or creating a workspace with it, ties the bucket to this Anthropic organization, and you should regard that as permanent.